Ren is an indie developer who signs in to Claude Code with a claude.ai subscription. A new Anthropic API capability has appeared in beta, Claude Code has no native support for it yet, and Ren wants to try it now. The `--betas` flag doesn't help, because it requires API key authentication.

The environment variable `ANTHROPIC_BETAS` fits this case, since it also works with a claude.ai subscription. It takes a comma-separated list of additional `anthropic-beta` header values, which Claude Code includes in its API requests. Ren substitutes the real beta names for the placeholders:

```bash
export ANTHROPIC_BETAS="first-beta-name,second-beta-name"
claude
```

Only the extra values belong in the list. Claude Code already sends the beta headers that it needs for its own features. The variable exists for opting into an Anthropic API beta before Claude Code adds native support.